**One tool call, stage by stage, under Claude Code's sec-default mod**

This sequence follows a call the model sends in a session where the built-in `sec-default` mod is seated and a person has installed a plugin of their own in the user tier.

**An early exit.** If the person has a classic `PreToolUse` hook that allows the call, the mod has nothing to act on. The engine raises no ask, `tool.check` does not run, and the host is never asked, just as when no plugin is loaded.

**The permission check.** Otherwise `tool.check` fires. Where the plugin may have rewritten the verdict, sec-default runs the dispatch again without the user tier and can hold the resulting deny or ask over the plugin's answer.

**The notice.** The mod reports a held verdict with a line sent past the user tier, under its `ui.log` row. A hook of the person's that heard the line would execute inside sec-default's own `tool.check` hook, and the engine omits a hook from anything raised from inside it.

**The classifier.** A held ask continues as it would with no plugin loaded, and in auto mode `tool.judge` fires just before the classifier is asked. Here the plugin's answers are weighed as follows:

- Its allow does not take the classifier's place, apart from an allow of its own `$.agent.call`, which has separate conditions.
- Its ask gives way to a deny.
- Its rewording gives way to a built-in's or an organization's verdict.
- Its deny stands.
- Its ask stands where the classifier gave no verdict, unless a host answers the ask or a ceiling caps the tool.

**After a block.** A held block goes on as the classifier's own, so whatever can follow a block with no plugin loaded can follow it here. The plugin's ask is not kept for it.